**A meeting the app never created**

Kwame supports a consultancy's client-call tracker, built from the Node.js example in the partner-built Zoom plugin's REST + webhooks chaining guide. Most calls in the list begin as `scheduled`, but one entry reads `unknown`, and he wants to know where it came from.

The REST path and the webhook path write to one shared `meetingStore`. A meeting created through REST is stored with status `scheduled` and zero participants:

```js
meetingStore.set(String(data.id), { status: 'scheduled', topic: data.topic, participants: 0 });
```

When a webhook event names a meeting ID that is not yet in the store, the handler creates an entry with status `unknown`:

```js
if (id && !meetingStore.has(id)) meetingStore.set(id, { status: 'unknown', participants: 0 });
```

Kwame's entry was therefore created by an incoming event. A `meeting.started` or `meeting.ended` event for that ID changes its status, just as it does for meetings created through REST.